`service.name`, `service.version`, and `git.sha` are the resource attributes that the Claude for M365 add-in (Claude for Excel, PowerPoint, Word, and Outlook) sets on every span and log record it sends to a custom OpenTelemetry collector. `service.name` has the fixed value `office-agent`, `service.version` has the fixed value `1.0.0`, and `git.sha` holds the build commit. Since `service.version` never changes, use `git.sha` to tell builds apart. Custom collectors are available to Claude Enterprise organizations and to direct-provider deployments on Amazon Bedrock, Google Cloud Vertex AI, Microsoft Foundry, or an LLM gateway.